Giving engineering, delivery and sales teams tools that match how each of them works was the aim behind one startup's in-house marketplace of specialized internal agents. The marketplace is arranged by role, and the company's engineers spin it up with Claude Code. Jack O'Hara, who founded and leads Translucent as CEO, described this arrangement at his company in the August 20, 2026 article "The Claude Code guide for startups."